**Do `Get*` and `List*` cover compliance review on Claude Platform on AWS?**

*Our read-only role allows `aws-external-anthropic:Get*` and `List*`. I believed that reaches every GET route, including compliance review cases. True?*

Not for compliance review. On Claude Platform on AWS, those `GET` routes use IAM actions that begin with `Reveal`, and neither wildcard matches that verb:

| Route | IAM action |
| --- | --- |
| `GET /v1/compliance/review/cases` | `RevealAccountComplianceReviewCases` |
| `GET /v1/compliance/review/cases/{id}` | `RevealAccountComplianceReviewCases` |
| `GET /v1/compliance/review/notices` | `RevealAccountComplianceReviewNotices` |
| `GET /v1/compliance/review/items/{id}` | `RevealAccountComplianceReviewItem` |

One action, `RevealAccountComplianceReviewCases`, covers both the case list and a single case. A role that must read these routes needs the matching `Reveal` actions granted in addition to its existing wildcards.